**Tracing a conversion in Salesforce**

To see whether a record has been converted and which account, contact and opportunity IDs go with it, a Salesforce REST API caller reads `IsConverted`, `ConvertedAccountId`, `ConvertedContactId` and `ConvertedOpportunityId`. Alongside them the record has `Company`, `Rating`, `Status`, `LeadSource`, `OwnerId`, `Email`, `FirstName` and `LastName`. All twelve are common fields of the `Lead` object type, as listed by the salesforce plugin's salesforce-api skill in Anthropic's claude-tag-plugins repository.